**Q: New to npm here. I tried to upgrade Claude Code with `npm install -g @anthropic-ai/claude-code@latest` and got `ENOTEMPTY: directory not empty, rename`. What does it want from me?**

npm failed while moving your existing Claude Code package directory aside. Look in the output for the line that begins `npm error path`, which names the directory npm couldn't move. Delete that directory, along with any `.claude-code-*` directories beside it. Those are leftovers that earlier interrupted runs can leave behind.

Then reinstall by running the same install command again. On npm 12, follow the npm 12 fix instead: use the native installer, or allow Claude Code's install scripts through `allow-scripts`. Finish by checking:

```bash
claude --version
```

A working install prints a version number such as `2.1.211 (Claude Code)`.